**Q: Our traffic on the Claude API is spiky. If a burst blows past the tokens per minute we committed to for Priority Tier, do those extra calls just fail? Do I need to write logic to resend them at a lower tier?**

No resend logic is needed for that case. Requests above your committed Priority Tier capacity move to the standard tier automatically, where they get best-effort availability instead of top priority.

To see where a call landed, read `service_tier` in the response's `usage` object. The `anthropic-priority-input-tokens-remaining` and `anthropic-priority-output-tokens-remaining` headers show how much committed capacity is left.

Regular rate limits are a separate matter. A request assigned to Priority Tier draws on both your Priority Tier capacity and your regular rate limits, and it is declined if serving it would exceed those rate limits.